`templates/settings.json` is a template of deny rules shipped in the Claude Code Migration Kit, the starter kit for large-scale language migrations in the GitHub repository anthropics/code-migration-kit-with-claude-code. Deny rules are permission rules that block agents from running certain commands. The file belongs at `.claude/settings.json` in the repo being migrated, and the human installs it by copying:

```
cp templates/settings.json <target repo>/.claude/settings.json
```

The kit's documentation describes this step firmly: "The install is a copy, not a suggestion."